Claude Platform on AWS sign-up starts on its service page in the AWS Console. Click **Sign up**, review the terms (Anthropic's End User License Agreement, the AWS Privacy Notice, and the AWS Customer Agreement), select the agreement checkbox, and click **Continue**. Stay on the page: AWS takes a few minutes to handle the AWS Marketplace subscription and then redirects you automatically. If your organization has a private offer from Anthropic, the Console looks it up and prompts you to accept it in AWS Marketplace.